**Q&A from an operations meeting: where limit requests and cost queries appear in CloudTrail**

The team runs on Claude Platform on AWS. CloudTrail sorts each `aws-external-anthropic` action into Data events (high-volume, data-plane operations) or Management events (control-plane operations).

*Someone asked for a rate limit increase. Which class is that?* Rate limit increase request actions are Management events. The requester needed the Claude Console Admin role, `ListAccountRateLimitIncreaseRequests` to see **Request higher limits** on the **Rate limits** page, and `CreateAccountRateLimitIncreaseRequest` to submit. Both actions are account-scoped and granted with `Resource: "*"`. Simply viewing the limits bypasses IAM action checks.

*Our dashboard pulls cost figures. It is account-scoped too, so is it a Management event?* It is not. `ListAccountCost` (`GET /v1/organizations/analytics/cost`) and `ListAccountUsage` (`GET /v1/organizations/analytics/usage`) authorize the Usage and Cost Analytics API. They ignore workspace ARNs and need `Resource: "*"`, yet CloudTrail treats them as Data events.

*What is the complete Management list?* It holds vault, webhook, workspace, external key, telemetry destination, compliance, and rate limit increase request actions.

*Why are vaults and webhooks on it?* They hold secrets, namely vault credentials and webhook signing secrets, and they benefit from default-on audit logging. The other five families are organization-scoped control-plane operations.

*Where does everything else go?* All other actions are Data events. That includes inference, batch, model, file, skill, user profile, and usage and cost actions, plus the Claude Managed Agents actions that are not vault or webhook actions.